**Q: Forgot to attach a vault when I started my Claude Managed Agents session. I figured I'd patch it in with `sessions.update()`. Will that work?**

It won't. `vault_ids` is create-only, so `sessions.update()` cannot change which vaults a session uses. That call can replace `agent.tools` and `agent.mcp_servers` while the session is `idle`, but the vault list stays as it was at creation.

A vault is the store that holds credentials, such as OAuth credentials for MCP (Model Context Protocol) servers, and a session receives its vaults from the create request. To get the vault attached, create a session that names it from the start:

```json
{
  "agent": "agent_abc123",
  "environment_id": "env_abc123",
  "vault_ids": ["vlt_abc123"]
}
```